# Worked example: turning raw HTTP requests into Anthropic TypeScript SDK calls

Suppose a script issues these five requests by hand and is being moved to the beta methods of the Anthropic TypeScript SDK:

```
GET  /v1/organizations/me
GET  /v1/user_profiles/eligibility_lists/{eligibility_list_id}/content
POST /v1/user_profiles/{user_profile_id}/providers/google/data_controls
POST /v1/tunnels/{tunnel_id}/rotate_token
POST /v1/compliance/review/cases/{case_id}/respond
```

The same requests as SDK calls follow, where `client` is the SDK client and each spread object holds that call's parameters:

```ts
await client.beta.organization.retrieve();
await client.beta.userProfiles.eligibilityLists.download(eligibilityListID, { ...downloadParams });
await client.beta.userProfiles.providers.google.dataControls.update(userProfileID, { ...updateParams });
await client.beta.tunnels.rotateToken(tunnelID, { ...rotateParams });
await client.beta.compliance.review.cases.respond(caseID, { ...respondParams });
```

The first path says `organizations`, but the SDK property is the singular `organization`. The call has no arguments and returns a `BetaOrganization`.

The `/content` suffix in the second path maps to a method named `download`, which fetches the eligibility list's content and returns a `Response`.

For the third, the verb picks the method. POST maps to `update`, while a GET on that identical path would map to `dataControls.retrieve(userProfileID, { ...params })`. Both return `BetaGoogleManagedDataControls`.

In the fourth, `rotate_token` becomes `rotateToken`. Its neighbor, POST /v1/tunnels/{tunnel_id}/reveal_token, becomes `revealToken(tunnelID, { ...params })`. Each of the two returns a `BetaTunnelToken`.

The last path maps segment by segment to `compliance.review.cases.respond` and returns a `BetaComplianceReviewCase`. Reading a case with GET /v1/compliance/review/cases/{case_id} maps to `cases.retrieve(caseID, { ...params })`, which has the same return type, and GET /v1/compliance/review/cases maps to `cases.list({ ...params })`, which returns a `BetaComplianceReviewCasesPageCursor`.